**`AuthToken` or `ApiKey` in the Anthropic C# SDK**

*I have an access token that came from Workload Identity Federation. Does it go in `ApiKey`? The two properties look interchangeable to me.*

Put it in `AuthToken`. The two properties of the C# `AnthropicClient` are for different kinds of credential. `AuthToken` takes an access token, and a token issued through Workload Identity Federation is one example. `ApiKey` takes a Developer API key.

```csharp
using Anthropic;

AnthropicClient tokenClient = new() { AuthToken = "my-access-token" };
AnthropicClient keyClient = new() { ApiKey = "my-anthropic-api-key" };
```

These properties are the way to pass a credential yourself. Their environment equivalents are `ANTHROPIC_AUTH_TOKEN` for the token and `ANTHROPIC_API_KEY` for the key.